**Limits of Claude Code worktree isolation**

Worktree isolation in Claude Code blocks defined tool calls against the main checkout, but it leaves gaps. A command from a session isolated in a git worktree can still write files into the main checkout without git, for example with `cp` or a shell redirect. It can also get there with git when Claude Code can't tell from the command's text where git runs, such as inside a script or when the command works out the path as it runs. Your permissions and sandboxing settings still apply to such commands.